Shadow mode is how Anthropic's article "The path to an AI-native SDLC" recommends first running a new agent. The team grades the agent on its eval set, lets it assess live changes without taking action, and compares its output with the team's decisions. The eval set is run again whenever a rule, a skill or the model changes. Shadow is the middle of three testing stages: by hand, until the agent catches past bugs; in shadow, until it misses nothing serious that reviewers catch; and automated, where Claude reviews before a person approves and the team pauses if reverts rise.